A running coach app has many users returning to training after childbirth. Some mention that they are nursing and ask about a pain tablet or a chafing cream for themselves. The developer is comparing three models and wants to know what each one's ready-made medicine guidance covers.

Anthropic's medication dosing blocks, `<medical_guidance>` text for the system prompt, differ on this point. The Claude Opus 5.6 and Claude Sonnet 5.6 blocks cover over-the-counter warnings for people who are pregnant or breastfeeding. The Claude Fable 5.2 block does not.

Under its block, Claude Opus 5.6 answers the question and briefly mentions any pregnancy or breastfeeding warning, such as a label's advice to ask a health professional before use. Some labels, including those of many skin products, carry no such advice, and Claude Opus 5.6 doesn't claim that they do. Whichever model the app calls, its own block is copied exactly as written.